**Can I hard-code dollars when I display spend summary figures from the Claude API? And what time span do the numbers cover?**

Read the `currency` field instead of assuming dollars. In the Claude API's `SpendSummary` object, `currency` is the ISO 4217 code of the organization's billing currency, such as `"USD"`. It is the unit for both `amount` (the effective limit) and `period_to_date_spend` (the spend so far). Those two values are expressed in the currency's minor unit, which is cents for USD.

The time span comes from `period`, the period that the row's effective limit and spend are reported for. Its value is `"daily"`, `"weekly"` or `"monthly"`. A row with `"currency": "USD"` and `"period": "daily"` reports a daily limit and the current daily period's spend, both in cents.